**`inferenceGatewayApiKey` in Claude Desktop on 3P**

`inferenceGatewayApiKey` carries the static API key that Claude Desktop on third-party (3P) sends to a self-hosted LLM gateway. The administrator generates the key in the gateway and distributes it in the managed profile under this name. Devices need no preparation. A static key suits a proof of concept, or an organization whose gateway already issues per-team keys. Note that the key is a long-lived secret.